A freelance developer helping a catering business wants to understand how an assistant finds the right database call without hard-coded parameter names. The `crm-autopilot` skill in Anthropic's small-business plugin uses Salesforce's Headless 360 server, which exposes four tools: `discover`, `describe`, `dispatch_readonly` and `dispatch`. Every Salesforce step in the skill has the same three beats.

First, `discover` takes a need in plain words, such as "find a contact by email", and returns ranked operations. Second, `describe` is called on the chosen operation to read its parameters and any ordered steps before calling it. The skill says never to skip this beat, because parameter names belong to the operation, not to the skill's reference file `salesforce-fields.md`. Third, `dispatch_readonly` or `dispatch` makes the actual call.